**How to fill in governance and safety oversight in FDA-Clinical-Protocol-Template.md**

This template ships with the clinical-trial-protocol skill in Anthropic's anthropics/healthcare GitHub repository. It is meant for NIH-funded Phase 2 and 3 trials run under an Investigational New Drug (IND) or Investigational Device Exemption (IDE) application. The steps below cover Section 10.1.5, "Key Roles and Study Governance", and Section 10.1.6, "Safety Oversight", which follow Section 10.1.4, "Future Use of Stored Specimens and Data".

1. Enter two sets of contact details in Section 10.1.5, one for the Principal Investigator and one for the Medical Monitor. Each set has a name, degree and title, an institution name, an address, a phone number and an email.
2. Briefly describe any study leadership committees and their roles. A Steering Committee, an Executive Committee and a Subcommittee are the template's examples, and specific members need not be listed.
3. Describe country-specific administrative requirements or functions that materially affect the conduct of the study.
4. Put the list of study team roles and responsibilities, for those who conduct, manage or oversee the trial, in the document that the template calls the MOP.
5. Choose appropriate safety oversight for Section 10.1.6. It could include a Safety Monitoring Committee (SMC), a Data Safety Monitoring Board (DSMB), a Safety Assessment Committee, and/or an Independent Safety Monitor (ISM). Consider independent oversight for every study, because the template calls it important for human subjects' protection and data integrity.
6. Identify the type of oversight clearly, along with any known responsibilities for safety and data integrity.
7. Describe the composition of the SMC or DSMB, the frequency of interim data review, the final data analysis and the method of reviews. Further detail on DSMB membership, responsibilities and administration goes in a separate DSMB Charter.